**Who decides how much the model thinks**

A homework-help app receives everything from one-line arithmetic to multi-step physics problems. Its developer wrote a classifier that guesses each question's difficulty and assigns a fixed number of reasoning tokens, a habit from working with earlier Claude models.

That habit comes from extended thinking, the manual mode on earlier models in which the developer sets `budget_tokens`. Claude Sonnet 5 (`claude-sonnet-5`) uses adaptive thinking, which lets the model decide how much to think. Adaptive thinking is on by default on Claude Sonnet 5, so the app does not have to turn it on.

The developer still has a control. The `effort` parameter steers the depth of thinking, and it defaults to `high` for Claude Sonnet 5 on the Claude API. In place of computing a token budget for each question, the app can pick an `effort` level and leave the amount of thinking to the model.